An internal dashboard at a game studio shows Claude security controls as green or red. One morning two sign-offs have expired. One tile turns red, and the other shows a status the code never handled.

Both results are normal for Security posture, the claude.ai page that rates an organization's settings against Anthropic's recommended controls and whose results the Compliance API exposes. A sign-off there is called an attestation. With no attestation in effect, the result depends on the kind of control. An automatic control, such as `sso_enabled`, follows its automatic check of the current value against the recommended value. A manual control, such as `oauth_conditional_access`, is one Anthropic cannot read, so a person decides it; without an attestation, its result is Not attested (`not_attested`).

The dashboard needs a separate state for `not_attested`. It means no one's statement is in effect, which differs from `failed`.